**Q: After running the Clinical Trial Protocol skill from anthropics/healthcare for a bit, I have two JSON files and no protocol text yet. Where did they come from?**

They are the outputs of the first two steps of the skill's six-step workflow. Step 0, Initialize, collects information about the intervention, such as whether it is a device or a drug and what the indication is. It writes that to `intervention_metadata.json`. Step 1, Research, searches ClinicalTrials.gov and finds FDA guidance, and its output is `01_clinical_research_summary.json`. Protocol sections begin at step 2, Foundation, which produces the Markdown file `02_protocol_foundation.md`. The ClinicalTrials.gov search relies on the ClinicalTrials.gov MCP server, and FDA guidance documents are found with WebSearch.